**Giving an agent known customer facts before the first conversation**

A retailer often knows a good deal about a customer before any chat begins: what sits in the account profile, and what was bought recently, such as an olive canvas tote for $89. An agent built on Claude Managed Agents can start with that knowledge when the application writes it into the customer's memory store, the persistent file store that sessions attach. The timing matters in production: this write belongs ahead of session creation, so the first session already finds the files. The practice is called seeding the store, and it relies on the memory feature of the Claude Managed Agents public beta.